**Q: I've designed in other tools for years and I'm adding a feature to an app we already ship. Can Claude Design start from our actual screens?**

It can. When you design a feature for an existing app or website in Claude Design, connect GitHub or work from your local codebase in Claude Code. Claude fetches your components and existing screens and uses them as a starting point. On accuracy, Anthropic product designer Nate Parrott wrote on July 24, 2026 that "with a few tries it can recreate your existing designs with pretty high fidelity," so expect some iteration before the match is close. He lists this under the practice of giving Claude your real context.